Kwame supplies uniforms to local clinics. One of his HubSpot deals still reminds him to send pricing, although he emailed the price list days ago. Another shows no reminder, even though Monday's meeting ended with a clear promise to deliver samples.

Both cases are flagged by the next-step check in `crm-autopilot`, a skill in Anthropic's small-business plugin. The check asks whether `hs_next_step`, HubSpot's next-step field, still reflects what was agreed in the latest email or meeting. It gives two kinds of evidence: the field says "send pricing" and a later email shows pricing was sent, or the field is blank and a recent meeting explicitly set a next action.

The skill tells Claude to propose a new value, or a blank if the step is completed, with current → proposed shown side by side. Kwame approves before anything is written.